**Worked Example: From a Meeting Note to the Portfolio with the Dragonboat Plugin**

Suppose a product manager comes out of a customer meeting with a page of notes and uses the Dragonboat plugin for Claude to process them. The plugin's marketplace listing supplies a prompt for this case: "Create intake from this meeting note and assign to me." The listing's description of the result is that the notes are parsed into structured intake items.

This fits what the listing calls insights and feedback. It says the plugin can take calls, meeting notes and other insights and turn them into intake carrying semantic and ontology meaning. After that, the intake can be analyzed, prioritized and linked to portfolio items.

The plugin has six tools for creating records in Dragonboat:

```
create_capability
create_customer_request
create_entity_comment
create_objective
create_portfolio_item
create_solution_request
```

For connecting requests and portfolio items, it has four more:

```
link_portfolio_item_to_integration
link_portfolio_item_to_request
link_request_to_portfolio_item
promote_request_to_portfolio_item
```

Later, the manager can draw on the listing's two other example prompts. Asking "Show me all initiatives that are at risk." brings back at-risk items with each one's owner and health status. Asking "Find Q2 2026 portfolio items for the Platform team and create a slide deck." runs an agentic workflow that filters the portfolio by quarter and team and then hands off to produce a presentation.